Every month Elena, an engineering manager at an online retailer, tries to work out how much her team's coding assistant costs. The team runs Claude Code through Amazon Bedrock in the same AWS account as the storefront and data jobs, so she picks apart one shared bill in a spreadsheet. Deciding who may use the tool is similarly tangled with everyone's other permissions.

The recommendation for Claude Code on Amazon Bedrock is to create a dedicated AWS account for Claude Code, because that simplifies both cost tracking and access control. The new account needs the usual prerequisites: Amazon Bedrock access enabled, access to the Claude models the team wants, and appropriate IAM permissions. Enabling Anthropic models is done once per account, by opening the Model catalog in the Amazon Bedrock console, selecting an Anthropic model and submitting the use case form.